**Giving Claude access to a refused Google service in Claude Tag**

When Claude's work depends on a Google service that Agent Proxy refuses outright, for example Cloud Build, the fix is to reconnect the federated Google Cloud identity. An admin first removes it from the **Cloud roles** table and then connects it a second time, accepting that IAM alone will restrict access afterward. The option to leave unchecked during that new Claude Tag connection is **Block requests that mint new credentials**.